**Timeline: how the Blast Radius mod was built and checked**

Blast Radius is a Claude Code mod that holds risky shell commands for approval. Its README describes these stages.

**Idea.** Claude wrote ten ideas for mods, and Blast Radius was one of them.

**Build.** The mod was built with Claude in Claude Code, from a prompt that began "implement 1,2,7." Test runs and screenshots used Claude Sonnet 5; the finished mod calls no model.

**The waiting problem.** A hook gets 10 seconds for its own code, according to the README, and a person needs longer. Because time inside a `$` call isn't counted, the hold became a loop on `$.process.run(["sleep", "0.25"])` that ends once a button's `onPress` sets the decision.

**Live tests, before the review fixes.** In Claude Code, `rm -rf build` stayed held for more than 30 seconds; Cancel kept the files and Proceed deleted them. `git reset --hard` listed the two changed files, and `git clean -fdx` was held. Force pushes and migrations were checked against the command classifier only, not run.

**Independent review before release.** It found two problems in the measuring step. A glob-matched file named like a `find` action, such as `-delete`, could be read as an action. An earlier `cd` on the command line was ignored, so the wrong folder was measured.

**Fixes.** Relative paths now reach `find` with `./` in front, and the mod follows `cd` and `git -C`. Sizes use `du -k`, which works on macOS as well as Linux. Node tests against a stand-in for Claude Code cover the fixes, which had not been re-run in a live session.